Every model call that the merchant agent of Anthropic's `commerce-agents` repository makes through its Messages API runtime sends thinking, and calls from the analysis delegate behind `run_analysis` are no exception. The mode comes from `thinking_mode` and the effort from `thinking_effort`. For caching, each model call marks the most recent persisted message with a cache breakpoint, and that mark is applied solely to the request being sent out. The `merchant_agent_runtime` package refers to this breakpoint behavior as `rolling_conversation_cache`.